A developer at a furniture retailer is adding an order-triage agent that calls an MCP server under its own identity. Since no secret is stored, he assumes little else is kept either, and he wants to know what happens to old session transcripts.

The feature is workload authorization grants, a by-request beta in Claude Managed Agents. Having no stored secret doesn't change its data handling. It is not eligible for zero data retention (ZDR), with one exception: self-hosted Managed Agents under Legacy ZDR. Sessions are stateful resources, and their transcripts remain until the developer deletes them, so clearing old ones is up to him.

Workload authorization grants aren't eligible for HIPAA either, a status shared by every Managed Agents sub-feature. The endpoints these data handling terms apply to are `/v1/agents`, `/v1/sessions`, and `/v1/environments`.